Code that swaps old messages for a summary should first confirm that a summary exists. With threshold compaction (beta, Claude Messages API), which condenses earlier turns when a token threshold is reached, the internal summarizing step can go wrong if `tools` are defined in the request, because from time to time the model answers it with a tool call and writes no summary text. The response still includes the block meant to hold the summary, but it is empty. That outcome appears as a `compaction` block with `content: null`.